# Splitting a dataset across several Claude batches

Before submitting a big dataset to Claude for asynchronous processing, measure it in two ways: how many requests it makes and how many megabytes those requests occupy. A set of 250,000 short requests exceeds the 100,000-request maximum and needs at least three batches. A set of 5,000 bulky requests totaling 300 MB is well under that count but over the 256 MB maximum, so it must be divided as well. Whichever limit comes first bounds a Message Batch in the Message Batches API.